**Does a Claude user profile store the customer's chat history?**

I pictured it as a per-user folder of prompts and replies that builds up over time.

**Answer:** It doesn't contain conversation content. On Claude Platform, a user profile is the record that lets Anthropic distinguish one end customer's requests from yours and from other customers'. Its contents come from two places:

- You supply whatever details you choose about the end customer, such as a name or metadata. All of them are optional.
- Anthropic may set a program status or an enforcement status on the profile.

Nothing else is in it. Sending a profile's `uprof_` ID with a request attributes that request to the customer, but the prompts and responses don't become part of the profile.